Self-approval of a custom tool call in Claude Managed Agents happens when a script sends the `user.tool_confirmation` event for its own call. A client has two defenses, in order of preference. The first keeps API keys, Claude API access tokens and a self-hosted worker's cloud credentials where the script cannot use them. The second applies when that separation is impossible: the client records its user's answer before sending it, and it runs an `ask` call, meaning a call whose `evaluated_permission` is `ask`, only if that record allows it.